**Can I copy my built-in tool config entries into an MCP toolset?**

*I've configured the built-in agent toolset plenty of times, so I assumed MCP entries take a `type` and the same web settings as `web_fetch`.*

They share the `default_config` / `configs` pattern, but the entries differ. In Claude Managed Agents (beta), a Model Context Protocol (MCP) tool entry inside an `mcp_toolset`'s `configs` array has no `type` field, unlike entries in the built-in agent toolset. The web settings offered on `web_search` and `web_fetch` also don't apply to MCP tools. Only `name`, `enabled`, and `permission_policy` are accepted:

```json
{
  "type": "mcp_toolset",
  "mcp_server_name": "github",
  "configs": [{ "name": "delete_repository", "enabled": false }]
}
```

The `type` shown belongs to the toolset itself.